**I'm wary of AI tools changing live systems. If I connect Mojo — Pocket Capture to Claude, it'll start publishing new forms by itself, won't it?**

No. The Mojo — Pocket Capture connector can propose new capture forms and capture points, but its Claude marketplace listing says it never creates anything on its own. A proposal arrives in Pocket Capture as a draft, and you review and approve it. In the listing's words, "nothing goes live until you say so." So if you ask Claude to suggest a form for an upcoming event, the result is a draft waiting for your decision.